One integration per connector versus the ability to find thousands is the distinction drawn by an API search entry in the Claude marketplace. By that entry's account, all other connectors each contribute a single integration, while it contributes a way to discover thousands of them. The entry making this claim about itself is Jentic.